**Q: I'm new to Zoom integrations. If I follow the Zoom plugin's guide on meeting details plus events, which parts do I do once and which parts happen while my app is running?**

The "Meeting Details with Event Subscription" guide in the partner-built Zoom plugin (`anthropics/knowledge-work-plugins`) splits the work into two phases.

The setup phase is one-time. You configure event subscriptions, which tell Zoom which meeting events to send to your app.

The runtime phase has two steps. Your app calls `GET /meetings/{meetingId}` on the Zoom REST API and stores the meeting info: topic, host, settings and `join_url`. After that it receives meeting events by webhook, meaning Zoom delivers them to your endpoint as the meeting starts, as people join or leave, and as it ends.